To keep Claude from looking through earlier conversations, a user opens Settings > Your Claude and switches off one toggle; in the older Settings layout the same control is found under Settings > Memory. Turning it off has a second effect for people on Pro, Max, or Ultra plans who use Claude Duet, a research preview, because Duet's ability to search past chats follows the same setting. The toggle is labeled Search and reference chats.